**Q: Can I tell from the Claude API's response whether a beta feature name is misspelled or whether my organization just lacks access to it?**

Not from the error alone. When the `anthropic-beta` request header carries a value that does not exist, the Claude API returns 400 `invalid_request_error`. When the value exists but is not enabled for your organization, you get the same status, the same type and the same message:

```
Unexpected value(s) `<value>` for the `anthropic-beta` header.
```

Because the two cases look identical, investigate both: compare the value you sent character by character with the intended one, and consider whether it is enabled for your organization. Don't wait for a 403 to signal missing beta access, since that case is a 400. Retrying won't help, as a 400 is not retryable.